# The clocks that run when an EFS bucket on Amazon S3 stops accepting writes

Enterprise Frontier Safeguards (EFS), a Claude Platform feature in beta, lets a workspace use customer-owned storage: a bucket of your own to which Anthropic writes the workspace's Sealed Safety Data. When that bucket is on Amazon S3 and Anthropic can't write to it, several time limits start to matter.

**About one hour.** An outage that outlasts roughly an hour needs a human conversation. Tell your Anthropic account team at once, restore the bucket as soon as you can, and tell the team again when the bucket works. Fixing the bucket doesn't finish the job, because Anthropic then has to run a recovery, and that recovery isn't guaranteed to succeed.

**Up to 24 hours.** Requests to the workspace continue to work during a grace period that lasts 24 hours at most. Once it ends, Anthropic might refuse them. Successful requests therefore don't show that the bucket is receiving data.

**About 72 hours.** On Claude Platform, any Sealed Safety Data that Anthropic hasn't recovered is deleted about 72 hours after it was sent. This clock counts from the moment of sending. On Claude Platform on AWS the window can be shorter, so report a failure there to your account team as soon as you notice it.

These limits carry weight because no second destination takes over. Anthropic retries the failed writes, but only for a limited time, and it doesn't redirect the data to Anthropic-managed storage. A team that plans around the 24-hour grace period alone is protecting its request traffic while missing the one-hour point at which the account team should already know.